Two further problem types are documented for server-side fallback, the Claude API beta for retrying safety classifier refusals: a response from a model the developer did not expect, and errors caused by the `fallbacks` field. With `"default"`, Anthropic sets the routing by refusal category and can change it, while a list lets the developer name the models. On the error side, a list outside one to three entries returns a 400, as does any entry key other than `model`, `max_tokens`, `thinking`, `output_config` and `speed`.